**Our QA plan has a row called "Linked billing" and nothing next to it. What does testing even look like for that part of Claude Platform OAuth?**

Put "add test users to the app" in that row. For an app that uses Linked billing, adding test users is part of how you test it, and the developer workflow that covers test users also covers publishing, changing, and deleting the app.

Add a note to the plan about the product's status as well. Claude Platform OAuth is a Beta Service, which means prerelease software. Its endpoints, parameters, and behavior can change during the beta, so a result you record now may not hold later, and the service might not be suitable for production use.